Credits are the currency of a small app that lets users ask Claude to compare gym memberships on the web. The developer wants to show a price before each task and deduct the true amount afterward. So far he has hard-coded 6,610 tokens as the tool cost.

That number is only an approximation. For the browser use tool (`browser_toolset_20260801`), the published overhead figures all come with "about": about 6,670 input tokens on Claude Sonnet 5, about 6,610 on the other supported models, and about 880 more with all four optional member tools enabled. Disabling members with `configs` lowers the count.

Claude Platform gives him one source for each moment. Before sending a request, he calls the token counting endpoint for an estimate to display. After the Messages API responds, he reads `usage`, which reports the exact count for that request, and deducts credits from it.